**Our page says "You're approved" with a "Set up organizations" button. That means we can accept the EFS terms now, doesn't it?**

No. Two similar statuses on the Enterprise Frontier Safeguards (EFS, in beta) application page in Anthropic's Verification Portal lead to different places.

**Approved** with **Finish setup** tells you to continue to the Finish setup step.

**You're approved** with **Set up organizations**, the one you see, means the EFS terms aren't open to your company. To pursue EFS, click **Contact support**. Where Legacy zero data retention (Legacy ZDR) applies, you can still get the data retention exemption during Finish setup. That exemption lets an eligible organization use supported Covered Models, the Claude models that require data retention, under Legacy ZDR.